Following an old tutorial, a developer of a fantasy football recap app writes the opening words of Claude's reply himself and puts them at the end of the request. With Claude Sonnet 5.6 (`claude-sonnet-5-6`), the call fails with a 400 error.

That technique is a prefill: developer-written text in an `assistant` message placed last in `messages`. The Claude API accepts it only on Claude 4.5 and earlier models, and not if the model is retired on the platform in use, since all requests to a retired model fail. All other models, Claude Sonnet 5.6 among them, return a 400 error.

The app needs an alternative. It ends `messages` with a `user` message and describes the wanted format in the `system` field, or uses structured outputs for JSON that follows a schema. A system prompt instruction doesn't guarantee how the response starts, so the code checks the text.